**Q: I copied a plugin's hook into managed settings on our remote machine. When something gets blocked in a Claude Desktop SSH session, how can I tell it was my copy and not the plugin's original?**

Mark your copy. Add a test word to the message that the copied script blocks with. Start a new SSH session in Claude Desktop as a user that the hook applies to, and try a harmless action that the hook should block.

The test passes when the action is blocked and your word appears in the message. Take the word out of the script afterward.

If the test fails, recheck three things: the plugin variables that you replaced, the programs that the scripts call, and the permissions on the scripts' folder.